`BetaStorageChangedConcurrentlyErrorDetails` is the details type for the `storage_changed_concurrently` error in the Claude API's beta External Storage endpoints. That error is returned when another request changed a storage setting while the failing request was running. The object has two fields:

```
error_code: "storage_changed_concurrently"
field: string
```

The first repeats the error code, and `field` names the storage setting that changed.